# How to run the Contract Reasoning documents server

The engine behind Contract Reasoning, the contracts skill of Anthropic's experimental Claude for Healthcare plugin, is a local MCP server that owns the database and the document extraction. It needs Node.js ≥ 22.13 on the PATH.

**Find the code.** The server source is in the plugin's `servers/documents/` directory. The files are plain runnable `.mjs` that use `node:sqlite`, so there is no build step to perform. The plugin's `.mcp.json` runs `src/index.mjs` directly.

**Run it as an MCP server.** A bare invocation, with no arguments, speaks MCP over stdio:

```
src/index.mjs
```

**Run a single tool call.** Supplying a tool name and a JSON argument makes the same file act as a CLI that performs one call:

```
src/index.mjs <tool> '<json>'
```

**Pass document text.** With `-` in place of the JSON argument, the server reads the JSON from stdin. A heredoc, which is a block of inline text that the shell feeds to stdin, carries the JSON so that document text needs no shell escaping:

```
src/index.mjs <tool> -
```

**Inspect a finished run.** The `sql` tool is the way to look back at what happened. The database keeps the entire run queryable, including findings, citations, judgment calls and learned facts, and a run writes nothing beyond that.

**Know which module to open.** Three files divide the main work:

- `ingest.mjs` handles text extraction from the documents.
- `citations.mjs` implements citation verification.
- `engine.mjs` contains the run machinery.